The dataroom-watcher agent works alongside the closing-checklist skill in Anthropic's claude-for-legal corporate-legal plugin. It checks the closing checklist daily and pulls any status updates from email or Slack, if those are connected. It then posts the "what's blocking" report to the deal team channel. That report is the skill's Mode 4, which is the agent's output.